Claude Tag is a way for teams to work with Claude, Anthropic's AI model, starting in Slack. Anthropic announced on June 23, 2026 that Claude Tag was available in beta. The beta was offered to customers on two account types, Team and Enterprise. Anthropic described the product as new and listed Slack as its surface, where people tag @Claude in channels and delegate work to it.